Output and latency tolerance are two entries in a Claude API cost profile that is estimated from code. The output entry records how long visible responses are and what `max_tokens` is set to. The latency entry records whether a user is waiting on every response or whether some work can batch. Batch processing lowers cost without lowering output quality, but it adds latency, so the timing question decides whether it applies.